**Q: I assumed `subagents` in the `anthropic_beta_agent` data source would just be `true` or `false`, so I could drop it straight into a conditional. Isn't it a boolean?**

No. In the Anthropic Terraform provider's `anthropic_beta_agent` data source, `subagents` under `multiagent.multiagent_20261001` is a nested object with two attribute blocks, `disabled` and `enabled`. Its siblings `advisor` and `workflows` follow the same pattern, and none of the three is a boolean.

The `disabled` block has no attributes in any of the three cases. The details live under `enabled`: `advisor.enabled` has `model`, while `subagents.enabled` and `workflows.enabled` each have `inline_agents` and `predefined_agents`. For context, `advisor` covers whether the session's primary thread can consult an advisor model, `subagents` whether the agent can spawn session threads, and `workflows` whether it can start workflow runs. Everything here is read-only.